**"Removed from the marketplace" in Claude Code**

Seeing `Removed from the "your-marketplace" marketplace` tells a Claude Code user that a plugin they had enabled was retired by the marketplace's maintainer. Along with the message, the plugin's old key is deleted from their user, project, and local settings scopes. The maintainer triggers this by mapping the plugin's former name to `null` in the `renames` map of `marketplace.json`, as in `"legacy-linter": null`.